A student learning Claude Code, Anthropic's terminal coding tool, keeps getting stuck on small things. Some messages at launch are hidden and she wants to read them. A request fails and she stares at a blank input line. A subagent is still working and she doesn't know how to halt it.

Claude Code 2.1.326 added one aid for each of these moments:

- Pressing Ctrl+O shows hidden startup notices.
- After a request fails, a hint in the empty prompt says what to do.
- In a subagent's view, the footer shows an `esc to stop` hint where Esc would stop that subagent.

The footer hint has a condition: it is shown where pressing Esc would in fact stop the subagent. When she sees `esc to stop` in that view, Esc is the key that halts it.